A new organization is where some companies need to use Enterprise Frontier Safeguards (EFS), which they can offer to Claude customers in beta. For these companies, declaring the existing organization free of protected health information (PHI) is the step to avoid, whether the declaration would go through the account team or the Verification Portal. The rule applies to a company that has two things together: a Business Associate Agreement (BAA) with Anthropic and Legacy Zero Data Retention (ZDR).